Review the Business Associate Agreement (BAA) and the Implementation Guide before turning on HIPAA for a Claude Enterprise organization that has never enabled it, because organization settings offer no way to reverse the change. No separate second step follows for such an organization: as the Primary Owner enables HIPAA, the unified HIPAA configuration is applied along with it.